Path A in the Common Room roi-attribution skill produces account-level attribution. It takes the actions of one rep, one segment or one month and works out which accounts opened opportunities. The skill sets it apart from plain outcome questions, meaning counts and amounts of opportunities won or created, broken down by month, type or stage. Those outcome figures are rated as exact.